**Messages reported as sent that never arrived**

In Claude Code releases earlier than v2.1.224, an agent team message counted as sent whether or not the write to the teammate's mailbox file worked. From v2.1.224 the sending agent learns of the failure through its tool result, which is where to look because the terminal shows no banner for it. The text names the recipient and suggests a retry, for example `Failed to write to researcher's inbox — nothing was sent. Try again, or message the lead.`